`/brand-voice:generate-guidelines`, a command in Tribe AI's Brand Voice plugin for Claude Cowork, has a fallback order for runs where no sources are specified. It tells Claude to check, in sequence:

1. Whether a discovery report was generated in the current session.
2. `.claude/brand-voice.local.md`, for known brand material locations.
3. Connected platforms (Notion, Confluence, Google Drive, Box, SharePoint, Gong), for existing materials.

If nothing is available from any of these, Claude is to suggest running `/brand-voice:discover-brand`, the plugin's brand discovery command, first.